Nobody on a bike-share team remembers choosing a model provider, yet their rebalancing agent answers fine from the server that they installed. A developer asks where its model requests go and what they carry besides the dialogue.

The team runs self-hosted Claude Managed Agents, in which the server (`cma-server`) calls an inference provider whenever the agent needs the model. With nothing else configured, that provider is the Claude API. Every model call contains the conversation so far, tool inputs and tool results included. A call to the Claude API also carries three identifiers:

- the ID of the session
- the ID of that session's agent
- the ID of that session's environment

The Claude API is only the default. The server can instead send model calls to Amazon Bedrock, Claude Models on Google Cloud (Google managed), Microsoft Foundry, or your own model gateway.